A network administrator at a manufacturing company is retiring an old connection that let Anthropic reach the factory's internal tool servers. Some scripts still mention its hostname. He wants to know whether a replacement could take over that name, or whether another customer might receive it one day.

Neither can happen. The connection is an MCP tunnel, and its hostname appears as the read-only `domain` attribute of the `anthropic_beta_tunnel` data source in the Anthropic Terraform provider. Anthropic assigns this hostname. It is globally unique and never reused, even after the tunnel is archived. A replacement tunnel will therefore have a different `domain`. Because MCP server URLs are routed through a tunnel when their host is a subdomain of its `domain`, his scripts will need URLs under the new tunnel's hostname.